# Actor, Resolved By and Resolution: Three Types Compared

In the Claude API's beta organization endpoints, a spend limit increase request is a request to raise a spend limit. One such request can be retrieved with the Get Spend Limit Increase Request endpoint, `GET /v1/organizations/spend_limit_increase_requests/{spend_limit_increase_request_id}`. Three types with similar names describe different aspects of a request.

| Type | Question it answers | Possible forms |
|---|---|---|
| `BetaSpendLimitIncreaseRequestActor` | Who submitted the request? | `BetaSpendLimitUserActor` or `BetaSpendLimitScopedAPIKeyActor` |
| `BetaSpendLimitIncreaseRequestResolvedBy` | Who approved or denied the request? | `BetaSpendLimitUserActor` or `BetaSpendLimitScopedAPIKeyActor` |
| `BetaSpendLimitIncreaseRequestResolution` | How was the request resolved? | `BetaSpendLimitIncreaseRequestDecisionResolution` or `BetaSpendLimitIncreaseRequestAutoApprovalResolution` |

The first two types are built from the same pair of alternatives. Each is either a user actor or a scoped API key actor, and the difference lies in the role: `BetaSpendLimitIncreaseRequestActor` concerns the party that sent the request in, whereas `BetaSpendLimitIncreaseRequestResolvedBy` concerns the party that gave the approval or the denial.

The third type stands apart because it does not name a party. `BetaSpendLimitIncreaseRequestResolution` records the manner in which the request was settled, and its two alternatives are resolution types rather than actor types. One is `BetaSpendLimitIncreaseRequestDecisionResolution` and the other is `BetaSpendLimitIncreaseRequestAutoApprovalResolution`. A developer who wants to know "who" looks to one of the two actor-based types, and one who wants to know "how" looks to the resolution type.